A generated web UI or slide deck with a cream background near `#F4F1EA`, serif display text in Georgia, Fraunces, or Playfair, individual words accented in italics, and a terracotta or amber highlight follows a recognizable pattern. That combination is the default house style of Claude Opus 4.8, and the model returns to it consistently in both formats.